**Code review: an action that returns a component (Claude Agent SDK email agent demo, TypeScript)**

The code below was written against the types in the email agent demo's undated UI state proposal, a design whose checklist has no completed items. The `instanceId` and `componentId` values are placeholders.

```typescript
async function showBoard(context: ActionContext): Promise<ActionResult> {
  const board = await context.uiState.get<TaskBoardState>("task_board");
  context.log("Loaded board", { count: board.tasks.length });
  return { success: true, components: [{ componentId: "kanban" }] };
}
```

**Comment 1: unchecked null.** The signature is `get<T>(stateId: string): Promise<T | null>`, so `board` can be `null`. This holds wherever `uiState` appears, since `ActionContext`, `ListenerContext` and `ComponentContext` share one get/set shape, with `set<T>(stateId: string, data: T): Promise<void>` for writes.

**Comment 2: missing `message`.** `ActionResult` requires both `success: boolean` and `message: string`. The optional fields are `data`, `suggestedActions` (`ActionInstance[]`), `refreshInbox` and the new `components`.

**Comment 3: incomplete instance.** Entries in `components` are `ComponentInstance` objects, which need `instanceId`, `componentId` and `stateId`. They differ from a `ComponentTemplate`, which has `id`, `name`, an optional `description` and a `stateId` naming the UI state that the component uses.

**Approved as is:** `context.log` is an existing `ActionContext` member, alongside `emailAPI`, `callAgent`, `notify`, `sendEmail`, `addUserMessage` and `addAssistantMessage`. The proposal adds only `uiState`.

Revised version:

```typescript
async function showBoard(context: ActionContext): Promise<ActionResult> {
  const board = await context.uiState.get<TaskBoardState>("task_board");
  if (board === null) {
    return { success: false, message: "No task board state found" };
  }
  context.log("Loaded board", { count: board.tasks.length });
  return {
    success: true,
    message: "Showing task board",
    components: [{ instanceId: "board-1", componentId: "kanban", stateId: "task_board" }]
  };
}
```